Two administrators at a consulting group compare what they see from Anthropic. Dana's script shows an announcement that Omar's script never returns, and Omar suspects a bug in his code. One rule in the Claude Platform's beta Compliance API can explain the gap. The List Review Notices endpoint lists Anthropic's notices to the organizations that the API key can reach, newest first by default:

```
GET /v1/compliance/review/notices
```

Each notice has a `case_ids` field naming review cases, and a notice is returned only if the API key can read every case in its `case_ids`. If Omar's key can read some of those cases but not all of them, the notice is left out of his list, while a key that can read them all receives it.